Because sessions are stateful resources, a transcript in Claude Managed Agents (beta) remains until you delete it. For `/v1/agents`, `/v1/sessions`, and `/v1/environments`, and so for the session threads of a multiagent session, the zero data retention (ZDR) status is "not eligible." Self-hosted Managed Agents under Legacy ZDR is the single exception to that status.